**Worked example: picking a model by cost per completed task**

Claude Academy's Introduction to Evals course follows Meridian, a fictional engineering consultancy that extracts a project ID, a schedule status and a top risk from monthly reports. Its eval has 50 cases, and its accuracy floor, the score it requires before using a model, is 90%. The demo was recorded in August 2026, and results will differ on newer models.

With the original prompt, Claude Sonnet 5 and Claude Opus 5 got all 50 cases right, and Claude Haiku 4.5 scored 84%. Upgrading would have cleared the floor, but it would also have raised the price of every request from then on, whereas a prompt edit takes minutes and can be tested at once. Meridian therefore stated when `null` is the right answer and asked for a supporting quote first. Haiku 4.5 rose to 100%, and its score on reports with no risk section rose from 50% to 100%.

Once every model clears the floor, the deciding figure is cost per completed task: run cost (the price of one model's pass through all the cases) divided by the number of correct answers.

| Model | Correct | Run cost | Cost per completed task |
|---|---|---|---|
| Claude Haiku 4.5 | 50 | $0.0468 | $0.0009 |
| Claude Sonnet 5 | 50 | $0.1250 | $0.0025 |
| Claude Opus 5 | 50 | $0.3040 | $0.0061 |

For Haiku 4.5, $0.0468 divided by 50 rounds to $0.0009, the lowest of the three. These figures used August 2026 standard prices, so a repeat of the calculation needs current prices and a fresh run.